**My rule so far: any 400 on a resume means the token is burned, so I throw it away. Sound?**

No. In the Claude API's Resumable Messages beta, two of the 400 codes are fixed with the token you already hold.

`resumption_token_invalid` means that the value you sent is malformed or isn't a token Anthropic issued. Send the token exactly as you received it, unchanged.

`resumption_request_changed` means that the resuming request departs from what the token allows. The cause can be a field, a beta header, the user profile or a block that differs, or a `max_tokens` value that is too low. Even a change in key order can count as a difference. Repair the request and send it with the same token.